**Order of operations for enabling EFS on a workspace in use**

*I'm writing our runbook. My draft says: enable EFS, then get customer profiles approved over the next week. Anything wrong?*

Reverse those two. Once Enterprise Frontier Safeguards (EFS) is on, Anthropic can refuse requests that lack an approved user profile ID. For an existing workspace, the sequence is:

1. Check what turning on EFS changes. If the workspace carries traffic, also check when Access Transparency, the record of Anthropic personnel's access to your data, turns on.
2. If the workspace carries traffic, get its customers' user profiles approved, send their IDs, and move any other traffic out.
3. Turn on EFS.

These steps don't apply to the Default Workspace or a Legacy zero data retention workspace, and workspaces linked to one customer have their own rules.